Most staff at a labor statistics office write reports and have no use for coding features, but six data engineers do. Their organization owner has been telling everyone else to ignore the option.

**Product availability**, on the **Config** page in Claude for Government, decides which products and features members get, and one directory group (a group brought in from the identity provider) can be treated differently:

1. In the organization's admin view, open **Config** under **Settings**.
2. With the organization shown in the scope bar at the top, turn **Code in Claude Desktop** off and save.
3. Choose the engineers' directory group in the scope bar.
4. Turn **Code in Claude Desktop** back on for that group and save.
5. Choose the organization again in the scope bar.